The `new-scenario` command is the scenario scaffolding tool that SEP-2484 (created 2026-03-27) specified for the Model Context Protocol (MCP) conformance repository. It runs through `npx` and takes a SEP number with `--sep`:

```
npx @modelcontextprotocol/conformance new-scenario --sep <number>
```

SEP-2484 stated that this tool, together with the structured traceability file format, would be added to the conformance repository before SEP-2484 itself reached `Final`. A conformance scenario is the set of checks covering a SEP's normative requirements.